Tracing cross-references in an agreement can start from either end: finding where a section is referenced, or finding the references inside a section. A Claude marketplace plugin has a tool named for each, `find_where_this_section_is_referenced` and `find_cross_references_in_this_section`. The pair belongs to Definely, whose listing says its MCP server can validate cross-references and be used to catch broken links and inconsistencies.